### `ArgumentError` from a one-line change

*All I did was add `stream: true` to my working `client.messages.create` call in the Anthropic Ruby SDK. Surely that's the switch for streaming Claude's reply? Is my gem broken?*

Nothing is broken, but that flag isn't a switch. In the Ruby SDK, `client.messages.create(..., stream: true)` never streams; it raises `ArgumentError`. Streaming from the Claude API has its own method, `client.messages.stream`, so drop the flag and change the method name:

```ruby
stream = client.messages.stream(
  model: :"claude-opus-5-6",
  max_tokens: 64000,
  messages: [{ role: "user", content: "Name three sorting algorithms" }]
)

stream.text.each { |text| print(text) }
```

If the request depends on beta features, the method to call is `client.beta.messages.stream(..., betas: [...])` instead.